Who turns a driver's output into a `tool_result` when Claude operates a browser or desktop? With the beta browser and computer toolsets, that work falls to Anthropic's Python or TypeScript SDK. Your driver, meaning the component that controls the browser or desktop, returns its output, and the SDK constructs the result from it. Earlier in the same exchange, the SDK applies the checks you set up and hands the driver only those calls from Claude that get through them.